**The scenario body**

The scenario body is the text after a bullet's bold name in a Claude Code agent's "When to invoke" list. The triggering guide in the plugin-dev plugin's agent-development skill says it should describe what happens and what the agent should do, in third-person prose with no quoted utterances. Its good example reads: "The user has just implemented a feature (often spanning several files) and asks whether everything looks good. Run a review of the recent diff and report findings." Transcript-shaped scenarios with `user:` and `assistant:` lines are not to be used, because they mix a turn-marker shape into the agent file.